`ZoomVideo.checkFeatureRequirements()` checks feature support in the Zoom Video SDK for Web. The static method returns a `SupportFeatures` object with three fields: `platform`, a string of browser or platform information, `supportFeatures`, an array of strings naming supported features, and `unSupportFeatures`, an array of strings naming unsupported ones. The Zoom plugin's video-sdk reference, in Anthropic's knowledge-work-plugins repository, gives this shape.

```typescript
interface SupportFeatures {
  platform: string;           // Browser/platform info
  supportFeatures: string[];  // Supported features
  unSupportFeatures: string[]; // Unsupported features
}
```